`[year]-[spring|summer|fall]` is the naming pattern for semester folders in the `handoffs/` directory of the legal-clinic plugin, found in Anthropic's claude-for-legal GitHub repository. Each such folder holds one semester's case handoff memos. The name is the year, a hyphen, and then `spring`, `summer` or `fall`, as in these examples:

```
2026-spring
2026-summer
2026-fall
```